A sales enablement lead is preparing a short training session and expects someone to ask what happens between typing a request and receiving copy that sounds like the company. She needs the sequence in order.

The brand-voice-enforcement skill, part of Tribe AI's Brand Voice plugin for Claude Cowork, lays out an enforcement workflow of five steps:

1. **Analyze the content request**: content type, audience, key messages and specific requirements.
2. **Apply voice constants**: the brand personality that stays the same across all content.
3. **Flex tone for context**: formality, energy and technical depth.
4. **Generate content** that matches the voice, follows the tone guidelines and uses preferred terminology.
5. **Validate and explain** which guidelines were applied and why.

Three steps come before any writing, so the draft rests on decisions about audience, voice and tone. The last step gives the user an account of those decisions and an offer to refine.